# Practice problems: matching Claude Opus 5.6 migration steps to a starting model

Migration steps for Messages API code exist for ten starting models: Claude Opus 5.5, 5, 4.8, 4.7, 4.6, 4.5, and 4.1, and Claude Sonnet 5.6, 5.5, and 5. Certain steps bind all ten, while others bind only a few. Each problem asks which models a step binds when the target is `claude-opus-5-6`.

**1. A codebase contains `between_tools`. What happens to it?**
It is a thinking type, and code from Claude Sonnet 5.5 removes it.

**2. Who replaces the `computer_20251124` tool?**
Amazon Bedrock users coming from Claude Opus 5.5 or Claude Sonnet 5.5. They adopt the computer use toolset.

**3. Three apps request fast mode, from Claude Opus 5.5, 5, and 4.6. Which need a check?**
All three, since those are the starting models for that step.

**4. How much output may one batch request ask for?**
At most 128,000 tokens. Apply the limit when leaving Claude Opus 5.5, 5, 4.8, 4.7, 4.6, Claude Sonnet 5.5, or Claude Sonnet 5.

**5. Which migration adds a branch like this Python one?**

```python
response = client.messages.create(...)

if response.stop_reason == "model_context_window_exceeded":
    # Handle the stop reason
    pass
```

The one from Claude Opus 4.1, which must handle this stop reason. It also updates the text editor tool if it uses an earlier version.

**6. What do Claude Opus 4.5 and 4.1 share?**
Among other steps, both remove prefilled assistant turns, and both replace `output_format` with `output_config.format` (Ruby: `output_config.format_`; Java, PHP: `outputConfig.format`; C#, Go: `OutputConfig.Format`).